**ANSI escape codes in the multi-line Claude Code status line example**

ANSI escape codes, which are character sequences that set terminal colors, supply the color in the multi-line example for the status line, Claude Code's script-driven bottom bar. The script uses `\033[36m` for cyan, `\033[32m` for green, `\033[33m` for yellow, `\033[31m` for red and `\033[0m` to reset. The Bash version outputs them with `echo -e`. The Node.js version writes the same codes with the `\x1b` prefix, as in `\x1b[32m`.

```bash
CYAN='\033[36m'; GREEN='\033[32m'; YELLOW='\033[33m'; RED='\033[31m'; RESET='\033[0m'
echo -e "${CYAN}[$MODEL]${RESET} 📁 ${DIR##*/}$BRANCH"
```